**Which shell runs my status line command on Windows?**

*I'm setting up a custom status line in Claude Code on a Windows laptop. I assumed the command always goes through PowerShell there. Is that right?*

Not always. The status line is the bar at the bottom of Claude Code that shows the output of a command you set under `statusLine` in your settings. On Windows, the shell that runs this command depends on what is installed. When Git Bash is installed, Claude Code runs the command through Git Bash. When Git Bash is absent, it uses PowerShell.

The difference affects how you write paths. Git Bash treats unquoted backslashes as escape characters, so write file paths in the `command` string with forward slashes.